A junior developer on a retail company's internal tools team is building a small form that lets an admin take a service account out of a workspace. He is unsure how many fields the form needs and where their values belong in the request.

Remove Workspace From Service Account, part of the Claude API's beta organization API, takes two path parameters, both strings. `service_account_id` is the ID of the service account, and `workspace_id` is the ID of the workspace. They go into the URL in that order:

```
DELETE /v1/organizations/service_accounts/{service_account_id}/workspaces/{workspace_id}
```

The response repeats them as tagged IDs, `svac_...` for the service account and `wrkspc_...` for the workspace. Behind the form, the request must carry an OAuth access token with the `org:admin` scope, because Admin API keys are not accepted.